While tidying an internal tool, a systems administrator named Ravi notices that its Claude credential was created two years ago and has never been changed. Nothing looks wrong, and he wonders whether to leave it alone.

Anthropic's advice is to rotate Claude API keys regularly. Rotation means creating new keys and deactivating the old ones, and it should happen on a consistent schedule. Every 90 days is given as an example of such a schedule. The purpose is to minimize the potential risk if a key is ever compromised. For Ravi, that means creating a fresh key for the tool, deactivating the two-year-old one and setting a recurring reminder for the next round. Rotation is routine upkeep; a key that he actually suspects of being compromised should be revoked immediately, without waiting for the schedule.